A security-minded engineer at a bike-share operator is choosing which secret to store for a job that tidies up the company's Claude project areas. He has four kinds of credential on hand and doesn't know which ones the job can use.

The job calls the Admin API's endpoints for workspaces, the units that divide an organization's Claude API usage. Three kinds of credential work:

- a Console Admin API key
- an access token with the `org:admin` scope
- a personal or service account key scoped to the organization

The third kind has the permissions of its user or service account, so what the job can do depends on whose key it is. His fourth candidate, a key scoped to a single workspace, doesn't work, and that includes workspace keys. On Claude Platform on AWS and Claude Models on Google Cloud (Anthropic managed), the cloud platform's base URL and credentials apply instead.